To plan next quarter's integrations, an operations developer at a landscaping franchise wants to know which outside services staff have hooked up to Claude and which ones they keep asking for. The current method is a survey that few people answer.

The Admin API's Connectors API holds that information. It is in beta for Claude Enterprise organizations. Beginning December 9, 2026, a Compliance Access Key with the `read:compliance_org_data` scope could read the organization's connectors and connector requests through it. The developer uses such a key to pull both and rank the requests.

To see what happened to a request, the developer can look at the Compliance API Activity Feed, which records the approvals, denials, and blocks that Enterprise Admin API keys make.